An Admin searching Claude Console for the control over members' thumbs up / thumbs down feedback to Anthropic should open the Data retention page, at platform.claude.com/settings/privacy. On that page, the feedback switch for the organization sits under the label "Usage data and feedback". Finding that label is the step that comes before toggling the switch.